The `content` field of a `web_search_tool_result` block, returned by the Claude API's web search tool, can be an empty list. That value means the search succeeded but matched no results, and it is not an error. Failures take another form: `content` becomes a single object of type `web_search_tool_result_error`. A search with no matches looks like this:

```json
{
  "type": "web_search_tool_result",
  "tool_use_id": "srvtoolu_a93jad",
  "content": []
}
```